A team lead keeps hearing that a report is "about long enough" and would rather see real numbers written down. The quality checklist of the initiating-coverage skill, in the equity-research plugin of Anthropic's anthropics/financial-services repository, ends with an Actual Count Verification step for this. Before an initiation report is delivered, blanks are filled in with actual counts:

```
DOCX Report:
- Page count: _____ pages (MUST BE 30-50)
- Chart count: _____ charts (MUST BE 25-35)
- Table count: _____ tables (MUST BE 12-20)
- Word count: _____ words (MUST BE 10,000-15,000)

XLS Model:
- Tab count: _____ tabs (SHOULD BE 15+)
- Model years: _____ historical + _____ projected
```

The four report counts must fall within their ranges, while the tab count should be 15+. If any count is below the minimum, the checklist says to stop and add content before delivery.